Students using a coding tutor should get answers drawn from a handful of official language manuals. For now the developer lists those sites in the prompt and filters the agent's cited links afterwards with a script.

In Claude Managed Agents, which is in beta, the limit can be placed on the tools themselves. The built-in web search and fetch tools search the web and retrieve content from URLs, and they can be restricted by domain in either of two forms. An allowlist names the domains the agent may reach. A blocklist names the domains it may not.

With a short, known set of manuals, the tutor calls for an allowlist. A blocklist would fit if the developer wanted broad access minus a few unwanted sites. The restriction is optional, so it applies only once the developer configures one.